AI Fluency for Scientists, the Claude Academy beta course, has each learner produce a file called "sharing rules". The learner tells Claude their role and research area and asks it to list the kinds of material they probably handle, with a suggestion for each: share it, change it first, ask first, or not share it. The learner corrects the list and downloads the file. Claude doesn't know the institution's policy, so anything uncertain should be marked "ask first".